**Q: I'm putting together a little dashboard that shows a Zoom recording's settings, lets people edit them, and displays its analytics. Which scopes should be on my list?**

Four scopes cover those endpoints, per the granular OAuth scopes reference in the Zoom plugin of Anthropic's knowledge-work-plugins repository.

Reading meeting recording settings uses `cloud_recording:read:recording_settings`, and changing them uses `cloud_recording:update:recording_settings`. Analytics are split across two endpoints for a meeting or webinar recording: the analytics details use `cloud_recording:read:recording_analytics_details`, and the analytics summary uses `cloud_recording:read:recording_analytics_summary`. The reference lists all four with an `:admin` variant and a `:master` variant alongside the base scope.